How does a real-estate listing writer know that its agent has finished? One developer's answer was a timer: thirty seconds of silence meant done. Slow jobs got cut short and quick ones waited for nothing.

Claude Managed Agents announces the end on the session's event stream, so no timer is needed. A client loop that tails the stream exits on two conditions. Either the session has terminated, or it has gone idle with a `stop_reason` other than `requires_action`. In TypeScript:

```ts
const stream = await client.beta.sessions.events.stream(session.id)

for await (const event of stream) {
  if (event.type === 'session.status_terminated') break
  if (event.type === 'session.status_idle' && event.stop_reason.type !== 'requires_action') break
}
```

An idle event whose stop reason is `requires_action` is not an exit, because idle alone doesn't mean the turn is over. If the stream throws or ends before either break fires, reconnect and read the event history, since the server can end a quiet stream with no error.